**Putting retrieved passages in Claude's own turn**

*Since the assistant is the one "doing the search", I added my `search_result` blocks to an `assistant` message in a Claude Messages API request. Rejected. Isn't that the logical place?*

The API rejects assistant messages that contain search results. These blocks are allowed only in user messages, in one of two positions: directly in the message content, or nested in a `tool_result`. In a tool flow, the assistant turn holds the `tool_use` block, and the results come back under the `user` role:

```json
{
  "role": "user",
  "content": [{
    "type": "tool_result",
    "tool_use_id": "toolu_01A09q90qw90lq917835lq9",
    "content": [{
      "type": "search_result",
      "source": "https://docs.company.com/overview",
      "title": "Product Overview",
      "content": [{ "type": "text", "text": "..." }]
    }]
  }]
}
```

Managed Agents is narrower and accepts only the tool result position.